Freshness in the Claude Code Analytics API is measured in about an hour, and granularity in days. After a user finishes some Claude Code activity, the data typically appears within 1 hour. What the API serves is limited to daily aggregated metrics, so it can't act as a real-time source. Anyone who needs live monitoring of Claude Code should consider the OpenTelemetry integration instead of this Admin API endpoint.